**The `cache_creation` object in per-user usage rows**

`cache_creation` reports the number of input tokens for cache creation on each row of the Claude API's legacy Get Per-User Token Usage response. It is an object, not a single number, and Anthropic's example splits it into `ephemeral_1h_input_tokens` and `ephemeral_5m_input_tokens`:

```json
"cache_creation": {
  "ephemeral_1h_input_tokens": 0,
  "ephemeral_5m_input_tokens": 0
}
```

The endpoint, `GET /v1/organizations/analytics/user_usage_report`, requires a Claude Enterprise plan and an API key with the `read:analytics` scope.